**Shouldn't tool output be an assistant message?**

*No human typed my database lookup's result, so I assumed that it belongs on Claude's side of the conversation. I'm building the loop by hand in Python with the Claude Messages API.*

The results go under the `user` role, even though your code produced them. When a response arrives with `stop_reason` set to `tool_use` (Claude is calling a tool), run the tool and extend the history in this order:

```python
messages.append({"role": "assistant", "content": response.content})
messages.append({"role": "user", "content": tool_results})
```

The first line records the assistant turn that asked for the tool, using the response's `content`. The second line, placed directly after it, carries what the tool returned. Send the extended `messages` list in the next request so that Claude can continue.